**As an admin, where can I see that Inference hooks rejected something? And does a rejection wipe the message?**

Look in your organization's Activity Feed, where every denial is recorded. With Inference hooks (Claude Enterprise only), your AI security server, the HTTPS service that returns allow or deny verdicts, is consulted before inference, so a denied request is rejected and the model never receives it.

Rejection doesn't erase the message, though. The Claude product that the person was using stores prompts and responses under its own data retention rules, and those rules apply to blocked messages too. On claude.ai, for instance, the blocked message stays in the conversation.